**I think the quarterly payment deadlines in the tax-season-organizer skill are 2025-specific and shouldn't be reused later. Correct? And what are they?**

Correct. The skill in Anthropic's Small Business plugin lists these estimated tax due dates for the 2025 tax year:

| Quarter | Period covered | Payment due |
|---|---|---|
| Q1 | Jan 1 – Mar 31 | April 15, 2025 |
| Q2 | Apr 1 – May 31 | June 16, 2025 |
| Q3 | Jun 1 – Aug 31 | September 15, 2025 |
| Q4 | Sep 1 – Dec 31 | January 15, 2026 |

According to the skill, the dates shift by a day or two each year around weekends and holidays, so the current year's dates should be confirmed rather than carried forward from this table.